**A letter to a new teammate about our long-running chat sessions**

Welcome aboard. Before you edit the chat module, here is the background on why it looks the way it does.

Our users keep one conversation with Claude Opus 5.6 open for a whole project, and we resend the history with each request, so the input keeps growing. We handle that with compaction, a beta feature of the Claude API. Once a request's input tokens reach the compaction trigger, which is 150K by default, the API summarizes the earlier context on the server without any prompting from us. If you ever propose a different model, check that it is supported: compaction is available on Fable / Mythos 5/5.1/5.2, Opus 4.6+ and Sonnet 4.6+.

Each turn makes this call through the Anthropic Python SDK:

```python
response = client.beta.messages.create(
    betas=["compact-2026-01-12"],
    model="claude-opus-5-6",
    max_tokens=16000,
    messages=messages,
    context_management={
        "edits": [{"type": "compact_20260112"}]
    }
)
messages.append({"role": "assistant", "content": response.content})
```

Notice three things. The method lives under `client.beta`. The beta string and the `context_management` edit accompany the accumulated `messages` list on every turn, including the early, short ones. And there is no trigger number anywhere, because we rely on the default and compaction fires by itself.

The last line is the one I would ask you to leave alone. When compaction happens, the response contains a `compaction` block, and that block has to go back to the API in later requests. Appending the whole of `response.content` keeps it. People are tempted to store just the reply string, since that is what the screen shows, but a history made of text alone drops the block. Extract text for display if you need it, and keep the full content list in `messages`.